`rna_velocity_velovi.md` is a reference file in the scvi-tools skill, part of the bio-research plugin in Anthropic's knowledge-work-plugins GitHub repository. It covers RNA velocity analysis with veloVI, which it describes as a deep learning approach that improves upon traditional velocity methods. RNA velocity estimates the future state of cells from unspliced and spliced RNA. The file's workflow begins by importing four Python packages and printing the versions of scvi-tools and scvelo:

```python
import scvi
import scvelo as scv
import scanpy as sc
import numpy as np

print(f"scvi-tools version: {scvi.__version__}")
print(f"scvelo version: {scv.__version__}")
```